Developers who use Claude to build on the Messages API or Claude Managed Agents can supply it with up-to-date reference material that spans eight languages. Claude Code users get the material as part of the bundle. It can also be found under `skills/claude-api` in Anthropic's skills repository, github.com/anthropics/skills. The material is packaged as an open-source Agent Skill, which Anthropic released on April 29, 2026, as the Claude API skill.